Untrusted output is the category that real results from a background tool fall into in an async tool loop on the Claude Messages API. Test-run output is one example. Its angle brackets should be escaped before the text is returned in a `tool_result` block. Anthropic's Python example returns only a fixed summary from its stand-in `run_tests` tool, and it flags the rule for real tools with a comment:

```python
# Real output is untrusted: escape its angle brackets.
```